**Pre-approved actions that aren't pre-approved in the cloud**

Aisha, a frontend developer, added pre-approvals for routine actions and a list of extra folders to her repository's `.claude/settings.json`, then committed the file. In a Claude Code cloud session running in an Anthropic-hosted environment, neither had any effect, though her blocking rules worked.

The two missing pieces are the `allow` permission rules and `additionalDirectories`. Both need workspace trust, and a cloud session in an Anthropic-hosted environment starts without it. Committing the file again won't change that.

Other parts of the same file are treated differently. Hooks and the `deny` and `ask` rules apply when the session started with one repository and none was added afterward. The exceptions are Claude Tag sessions, cloud threads in a project, PR Steward sessions and Approvals classifier runs.